Three pull requests were waiting in the morning after a Claude Code agent started at 10 p.m. and ran until 5 a.m. at Nuro, the autonomous driving company. The engineer who launched it, Kai Zhou, called the result "pretty impressive" in Anthropic's article "Running auto mode in production" from August 2026. In his view, that kind of workload is possible only with auto mode, which has a classifier evaluate each action so the agent does not wait on approval for every command.